Repository skill discovery is the Claude Managed Agents (beta) feature that scans a mounted GitHub repository's root `.claude/skills` directory at session start and makes the skills there available to the agent. It runs in cloud sandboxes. Self-hosted sandboxes do not support GitHub repository resources, so the `github_repository` mount that discovery depends on is not available to sessions running in them.